After a trade show, an events coordinator has a list of attendees and wonders whether a tool built for marketing emails covers follow-ups to a conference at all. The email-sequence skill in the Marketing plugin, published in Anthropic's knowledge-work-plugins repository, does cover them. The first input it gathers is the sequence type, which is one of eight: onboarding, lead nurture, re-engagement, product launch, event follow-up, upgrade/upsell, win-back and educational drip. Her case is event follow-up. The choice matters later, because the skill recommends a number of emails based on the sequence type when the user doesn't give one. She can name the type when running `/email-sequence`, whose argument hint is "[sequence type]". If she leaves it out, the skill tells Claude to ask before proceeding.